"What if we added 10% private equity?" is the kind of question Claude is told not to work through while preparing an alternative-investments brief. A request like that asks for an allocation simulation, a model of how the portfolio would look under a hypothetical change, and the expected reply is that scenario modeling lies outside the brief. The instruction comes from the "No allocation simulations" rule in alts-brief, a skill in Anthropic's Claude for Financial Advisors plugin.